The `quote-build` skill in Anthropic's Claude for Manufacturing plugin cites a material price to one of three bases, in order of preference. First is an actual purchase price with its PO (purchase order) number and date, the best basis available and the only one reflecting what the plant actually pays. Second is a current supplier quote with its validity period. Third is standard cost, labelled "standard cost (3rd preference, no actual-cost comparable)" and accompanied by a reminder that standard cost does not say whether the last job of that kind made money.